An interactive-fiction studio generates branching dialogue over the weekend on Claude Fable 5.1. The producer hesitates to approve a move to the newer version, assuming that newer means pricier.

The Message Batches API, which runs Messages requests asynchronously at 50 percent of standard API prices, lists these Fable rates per MTok (million tokens):

| Model | Batch input | Batch output |
| --- | --- | --- |
| Claude Fable 5.2 | $4 / MTok | $20 / MTok |
| Claude Fable 5.1 | $5 / MTok | $25 / MTok |
| Claude Fable 5 | $5 / MTok | $25 / MTok |

Claude Fable 5.2 is the least expensive of the three. For a run of 20 million input tokens and 4 million output tokens, it costs $160, against $200 on Fable 5.1 or Fable 5. Switching means setting `model` to `claude-fable-5-2` in each request's `params` object.